When a request fails, Rashid's Go prototype for a parking-garage signage system carries on silently because he discards the second return value. In the Anthropic Go SDK, `client.Messages.New` returns `message, err`, and the Claude API quickstart stops with `log.Fatal(err)` whenever `err != nil`.

The project starts as a module with `go mod init claude-quickstart`, followed by `go get github.com/anthropics/anthropic-sdk-go/v2`. The program imports `context`, `fmt`, `log` and the SDK path, which code refers to as `anthropic`:

```go
package main

import (
	"context"
	"fmt"
	"log"

	"github.com/anthropics/anthropic-sdk-go/v2"
)

func main() {
	client := anthropic.NewClient()

	message, err := client.Messages.New(context.Background(), anthropic.MessageNewParams{
		Model:     anthropic.ModelClaudeOpus5_6,
		MaxTokens: 1000,
		Messages: []anthropic.MessageParam{
			anthropic.NewUserMessage(anthropic.NewTextBlock("Write a short sign saying level 3 is full.")),
		},
	})
	if err != nil {
		log.Fatal(err)
	}

	for _, block := range message.Content {
		if textBlock, ok := block.AsAny().(anthropic.TextBlock); ok {
			fmt.Println(textBlock.Text)
		}
	}
}
```

Rashid saves this as `main.go`, and a failed call now ends the program before the reply is read.